**Did a Garvan professor really predict that most diseases would be treatable within roughly a generation?**

Yes, Professor Joseph Powell of the Garvan Institute of Medical Research made a forecast along those lines in an interview with Anthropic, using his own child as the yardstick. His son was in primary school at the time. Powell said he was confident that by the time the boy is an adult, "we will have effective treatments available for the vast majority of diseases that affect society today." He based that confidence on the acceleration his team had seen from the intersection of genomics and AI. It is Powell's personal prediction, and it concerns the diseases affecting society today.